Two approval clicks made in the same beat travel together in a single send in the assistant-ui quickstart from Anthropic's claude-quickstarts repository, since sends that race each other can be rejected while a Claude Managed Agents session is resuming. Each click identifies its tool call by putting the tool-use's event id (`sevt_...`) in `tool_use_id`. A `"result": "deny"`, with any `deny_message`, is delivered as the tool's result, and the README says the agent then adjusts instead of retrying. The event type carrying these decisions is `user.tool_confirmation`.